Before recommending any AI training to his staff, a middle school principal named Darnell asks one question: did the people who made it talk to teachers? He has sat through workshops that clearly had not.

"AI Fluency for pK–12 educators," a course on Claude Academy, answers that directly. Anthropic, the frontier AI safety company that makes Claude, created it in partnership with Teach For America, a leadership development organization with a network of more than 72,000 leaders who started in the classroom. The course draws on research with pK–12 educators about their actual needs, concerns and aspirations for adopting AI. It also builds on the course that Teach For America has produced for its constituents since 2023. Darnell can give his staff those origins when he proposes the course.